`HandleItem`, part of the environments support in the Anthropic Go SDK, was extended in version 1.74.0 (2026-09-18) so that it could continue a lease that another process had already started. The same version added a client for Claude on Microsoft Foundry to the SDK.